**404 when fetching a custom role listed on a Claude Enterprise group**

*I read a group through the Admin API, took an ID from `role_ids`, and requested that role. I got a 404. Is the data broken?*

Not necessarily. The `role_ids` field holds the IDs of the custom roles attached to the group, and you are right to resolve them with the custom role endpoints: `GET /v1/organizations/rbac_roles/{rbac_role_id}` for the role and `GET /v1/organizations/rbac_roles/{rbac_role_id}/permissions` for what it grants.

The catch is a difference in scope. In Claude Enterprise, groups are shared across the parent organization, but every organization keeps its own role catalog. If the role you request belongs to a different organization under the same parent, the fetch returns 404 for your key. Code that resolves role IDs should allow for that response.